**Which workspace did that request use?**

An engineer at an equipment manufacturer maintains a maintenance-manual search tool. The company has two Claude Platform workspaces, and only one is set up to write encrypted prompts and responses to the company's own bucket. After a deployment, she can't tell whether the tool's calls are getting that treatment.

The place to look is the credential or identifier the tool sends. On Claude Platform, the Developer API key or workspace ID sent with a request determines which workspace that request uses. Enterprise Frontier Safeguards (EFS), the beta Zero Data Retention offering behind the bucket setup, applies per workspace. If the deployed tool sends the key or ID of the workspace where EFS has taken effect, EFS applies to its requests. If it sends the other workspace's key or ID, that EFS setup doesn't apply.